**Returning a custom tool's output to a Managed Agents session**

Once a custom tool has produced its output, the application hands it to the Claude Managed Agents session (beta) as an event. The output is placed in `content` as a text block, the ID of the tool use (such as `sevt_abc123`) is placed in `custom_tool_use_id`, and `is_error` is `false` when nothing went wrong. The type that labels this event is `user.custom_tool_result`.

```json
{"type": "user.custom_tool_result", "custom_tool_use_id": "sevt_abc123", "content": [{"type": "text", "text": "Result data"}], "is_error": false}
```